**Agent profile: pr-test-analyzer**

**Home:** the PR Review Toolkit plugin in Anthropic's claude-plugins-official repository.

**Focus:** This agent reviews the quality and completeness of test coverage. Four things fall under its analysis. The first is behavioral coverage versus line coverage. The second is critical gaps in what the tests cover. The third is the quality and resilience of the tests themselves, and the fourth is edge cases and error conditions.

**Occasions for use:** Run it after creating a pull request (PR), when adding new functionality, or whenever the thoroughness of the tests needs to be verified.

**Rating scale:** Test gaps receive a rating from 1 to 10. The top rating, 10, means that the gap is critical and the test must be added.

**How to call it:** With the plugin installed, ask a question about test coverage. The plugin's README says that Claude automatically triggers the agent whose focus area matches the question. Its example for this agent is "Can you check if the tests cover all edge cases?" Other listed trigger phrases are:

```
"Check if the tests are thorough"
"Review test coverage for this PR"
"Are there any critical test gaps?"
```

**Questions that go elsewhere:** Because the match depends on the subject of the question, other wording reaches other agents in the plugin. "Review the error handling in the API client" triggers silent-failure-hunter, and "I've added documentation - is it accurate?" triggers comment-analyzer.